Configuration or data kept in a .toml, .xml, .yaml or .yml file is in TOML, XML or YAML format, and a file ending in .ipynb is a Jupyter notebook. Files with any of those five extensions can be understood by Claude, according to Anthropic, which lists them under "Data and config" and "Notebooks" on its Claude product overview page.